When a user says "add a hookify rule", "configure hookify", "write a hook rule" or "create a hookify rule", or wants help with the syntax and patterns that hookify rules use, one skill is described as the one to use. That skill is named `writing-hookify-rules`. Its frontmatter gives the version as 0.1.0, and it ships inside the hookify plugin, which Anthropic publishes in the GitHub repository anthropics/claude-plugins-official.

```yaml
name: writing-hookify-rules
version: 0.1.0
```